Gideon works in VS Code with two terminals open and remembers reading that Claude Code let several terminal sessions attach to the editor at the same time. After updating from 2.0.60 to 2.0.61, he wonders what happened to that capability and whether he misread the release notes.

He read them correctly, but the feature lasted a single version at that point. Claude Code 2.0.60 added VSCode support for multiple terminal clients connecting to the IDE server simultaneously. The next release, Claude Code 2.0.61, reverted that support, and the changelog gives the reason: responsiveness issues. Its entry reads, "Reverted VSCode support for multiple terminal clients due to responsiveness issues." So the capability was present in 2.0.60 and was taken back out in 2.0.61.